**What top-level fields come back when I archive a Managed Agents session?**

*I'm writing a struct for the archive response. Which keys should I expect at the top?*

The example 200 response from Archive Session (`POST /v1/sessions/{session_id}/archive`, Managed Agents beta in the Claude API) is a session object with these top-level keys: `id`, `agent`, `archived_at`, `async_tools`, `budget`, `created_at`, `environment_id`, `metadata`, `outcome_evaluations`, `resources`, `stats`, `status`, `title`, `type`, `updated_at`, `usage`, `vault_ids` and `deployment_id`.

Several identifiers in the example carry recognizable prefixes. The session's own `id` starts with `sesn_`, the `environment_id` starts with `env_`, and the entries in the `vault_ids` array start with `vlt_`. In that example, `archived_at` and `budget` are `null`, so allow for null there.